Rosa, a freelance developer, has finished a TypeScript server that exposes weather data over the Model Context Protocol (MCP). So far she has shared it by pasting a repository link into chat rooms, and she wants it listed somewhere searchable.

The MCP Registry fits: it hosts metadata about MCP servers, and the official `mcp-publisher` CLI tool submits that metadata. Publishing is the last step. Rosa first creates `server.json`, the file describing her server, then authenticates, and only then publishes:

```bash
mcp-publisher init          # generates a server.json template to edit
mcp-publisher login github  # authenticates with the registry
mcp-publisher publish       # final step
```

Because the Registry stores metadata and not artifacts, her npm package must already be on npm. She should also know that the MCP Registry is currently in preview, so breaking changes or data resets may occur before general availability.